**Q: I remember people complaining that deadlines for MCP SDK maintainers were too rigid. Those got dropped from the tiering proposal, right?**

No, they stayed. SEP-1730, the Model Context Protocol (MCP) proposal for SDK tiers created on 2025-10-29, acknowledged that the community had raised concerns about rigid timelines and kept time-based commitments anyway. It gave three reasons: timelines set clear expectations for users, they give maintainers measurable goals, and tier progression offers flexibility.

As examples of those commitments, Tier 1 SDKs had to acknowledge and triage issues within two business days, Tier 2 SDKs had to implement new protocol features within six months, and Tier 3 (experimental) SDKs had no timeline commitments for updates. The proposal is now Final and is kept as a historical record.